**The `OpenTelemetry` client property set to `false` (Anthropic C# SDK)**

The `OpenTelemetry` property of `AnthropicClient` accepts `false`, which switches off the OpenTelemetry spans that the Anthropic C# SDK would produce for Claude API calls. A span is the trace record of one operation. The switch is scoped to the single client that is constructed with it, such as `quietClient` here.

```csharp
AnthropicClient quietClient = new() { OpenTelemetry = false };
```